# Briefing for a team forking the single agent loop kit

**Terms.** The single agent loop kit, Anthropic's starter kit for moving a multi-agent system toward one agent loop, lives at anthropics/single-agent-loop-kit under the Apache-2.0 license. It comes AS IS. Nobody monitors issues or pull requests, so fixes for bugs and implementation of feature requests are not guaranteed. Forking it and adapting it to your own system is what the README suggests.

**What you can check without an API key.** The test suite runs with one command:

```bash
python3 -m unittest discover tests
```

It covers the scripts, the reference loop, and an offline run of both versions of the support-desk example.

**Late changes to loaders and scripts.** Several safeguards were added after the kit's two real-model runs and were checked offline only. The skill loaders reject a pair of skills sharing one name, and they reject any skill that links out of the folder. The scripts escape names taken from their input before printing them. `compare.py`, which sets two eval runs side by side, halts when a grade is not a number.

**Not run on a real model.** By the README's own account, none of the following has been run on one:
- the merge step and the upkeep step
- the finished `single_loop/` version of the example
- tasks t18 and t19
- a start from a repo that has no eval
- the kit on any system other than the example

The last item matters most to a fork, since your own system falls under it. The skill was also reworded after the second real run, and the README reports that no session has yet followed the reworded steps.